Syracuse University is a private research university in New York with more than 20,000 students. In October 2025 it gave a Claude license to every student, faculty member and staff member as part of a university-wide digital transformation, according to Anthropic's Claude Enterprise case study. The university put its attention on training, governance and the integration of AI into the classroom. At the same time, its data and AI team began building custom applications on Claude's models and connecting them to institutional data to support advising, fundraising and operations.